**Leaving Claude Opus 5, but not necessarily for another Opus. What else is in the current Claude lineup?**

Three models sit alongside Claude Opus 5.6. Prices are base input / output per million tokens.

- **Claude Fable 5.2:** $8 / $40, adaptive thinking always on, default effort `high`, knowledge cutoff Jun 2026.
- **Claude Sonnet 5.6:** $2 / $10, adaptive thinking always on, default effort `medium`, knowledge cutoff Oct 2026.
- **Claude Haiku 5.5:** from $0.10 / $0.50, adaptive thinking, default effort `medium`, knowledge cutoff Jun 2026.

Each has a 1M-token context window and a 128K max output on the synchronous Messages API, matching Claude Opus 5. With adaptive thinking the model decides how much to think, steered by the effort parameter; the defaults listed are those on the Claude API.